A translation bureau on Claude Enterprise splits its work three ways. Glossary upkeep lives in claude.ai projects, quick phrasing questions happen in loose chats, and its localization engineers run Claude Code and Cowork sessions. The developer of its internal margin tracker has been asked for a single spending line per language team, covering all three.

The Usage and Cost Analytics API can produce that line. It reports Claude Enterprise usage and cost by a tag, such as a cost code, across projects, chats, and sessions in one report. Chat and session tags are the labels for work outside projects, meaning chats and sessions in Claude Code and Cowork, and the report counts that work along with the projects.

This reporting is in beta and is open to eligible Claude Enterprise organizations. Its beta header is `analytics-usage-cost-2026-08-24`.